One-time or repeating gifts can be arranged from a Claude conversation for three kinds of recipient: yourself, a person you know, or a stranger. Such an arrangement is called a gift plan, and when it is made in Claude it does not start running by itself. It remains paused until the user visits supraise.com and switches it on. The plugin behind these gift plans is Shopping by Supraise.